Some Claude Desktop content outlasts a retention period in third-party mode. A project used within the period, or one with a scheduled task on, keeps its chats and tasks, and that task's runs survive as well only while the project coordinator is on and can run. Other examples of what remains are a task's artifacts, unlisted background tasks, sessions belonging to a different computer login or organization ID, and sessions that are running or visible in the active window. These exceptions apply to both `chatSessionRetentionDays` and `taskSessionRetentionDays`.